Analytics Chat, which answers plain-language questions about an organization's Claude usage, is found on the Analytics page in Claude. For the Enterprise plan it is generally available and on by default. Anthropic ties access to an existing view: a user who can see the All activity view under Analytics has access to Analytics Chat.